When a product begins retaining users by itself, a founder no longer has to prop up engagement with frequent outreach, incentives, personal follow-up and heroic energy, the constant intervention that retention demands before product-market fit. That move from pushing to pulling ranks among the clearest signals of real change, according to Anthropic's "The Founder's Playbook: Building an AI-Native Startup." The guide names this way of checking for product-market fit the effort test.